Three activity types in the Compliance API's `GET /v1/compliance/activities` feed cover turning on the HIPAA configuration and accepting its terms. `org_hipaa_self_serve_enabled` records that a primary owner accepted the Business Associate Agreement and enabled the HIPAA configuration through the self-serve flow. `org_hipaa_full_configuration_enabled` records that the unified HIPAA configuration was enabled, which extends the HIPAA configuration to unified Claude, Claude Code cloud sessions and other cloud features. `org_hipaa_artifacts_terms_accepted` records that an owner of the organization accepted the terms for using artifacts with the HIPAA configuration enabled.